**Q: I asked Claude Code for an artifact and got an HTML file on my disk instead of a link. Is that a bug?**

Usually it means a requirement isn't met. Artifacts are live pages that Claude Code publishes to claude.ai, and they require every availability condition at once: your plan, your authentication method, the model provider, your organization's policy, its encryption key setup, and the surface you run Claude Code on. When any one of those is not met, Claude writes a local HTML file or says it cannot publish. Being on an eligible plan is therefore not enough by itself. For example, a session that uses an API key cannot publish, because publishing needs a session backed by a claude.ai account.